**Pull request description: show the brief and the slide deck in the eval report**

*Context.* Our Claude-powered app reads a PDF brief and writes a pptx deck plus an HTML preview. We tune it with the Claude API `/claude-api hillclimb` workflow, where an eval runner scores each case and a report is built from its output. Until now a reviewer opening a case saw only filenames. The workflow expects a person to see the real artifacts that went into and came out of the flow.

*Change 1: inputs.* Each case's `results.jsonl` row now declares the brief. The full report viewer draws it above the first user turn.

```json
"attachments": [{"kind":"pdf","ref":"baseline/inputs/case_8.pdf","alt":"client brief"}]
```

*Change 2: outputs.* The runner saves both generated files under the variant directory (`v1/` for this round) and lists them on the trace turn that produced them. They appear below that turn.

```json
{"role":"assistant","content":"...","attachments":[
  {"kind":"html","ref":"v1/out/case_8.html"},
  {"kind":"file","ref":"v1/out/case_8.pptx"}]}
```

*Not in this change.* There is no rendering code. The full viewer's Transcripts tab already has slots for input artifacts, output artifacts and rich content in response text, so the runner only supplies data.

*Known limitation.* The full viewer has no preview for Office formats. The pptx is attached with kind `file` and shows up as a download chip, as a docx or any other unrendered kind would. Reviewers download the deck to inspect it and can read the HTML preview in place.